Reformatting all the code while also making a change leaves maintainers struggling to focus on the change itself. For that reason, contributors are asked to keep their edits to the specific thing they are contributing when they prepare a pull request. The request is part of the contributing guidelines for Anthropic's Prompt Engineering Interactive Tutorial in its Bedrock edition, found in the anthropics/courses repository on GitHub.